**Incident review: a cleanup job that left retired plugins in place**

*Setting.* A Claude Enterprise organization with a customer-managed encryption key runs a weekly job against the Plugins API. For each retired plugin, the job downloads the version's files as a backup and then deletes the plugin.

*What happened.* The key was unavailable during one run. The job began with `GET /v1/organizations/plugins`, received a successful response, and took that as a sign of health. Lists and reads normally succeed in this state, and the clue was that `display_name`, `description`, `manifest_version`, `release_notes`, and `components` were `null` while the other fields looked as usual.

The backup step, `GET /v1/organizations/plugins/{plugin_id}/versions/{version}/content`, returned `400` with `cmek_key_disabled`. Archive downloads fail with that code or with `cmek_key_network_blocked` during an outage, as do plugin creates, version creates, and served-version changes.

The job logged the error and went on to `DELETE /v1/organizations/plugins/{plugin_id}`. The retired plugins lived in the library marketplace, the one that the organization's first upload creates. Deleting a plugin there can return `400 cmek_key_disabled`, and it did. The plugin's skills must be withdrawn from claude.ai before deletion, that withdrawal needs the key, and so the plugins remained.

*Changes made.*

1. A successful list no longer counts as proof that the key is available.
2. A failed backup now stops the job before any delete, since the delete error is possible but not guaranteed.
3. The job handles `503` on the list, the download, and the delete, because any of them can return it while the key is unavailable.
4. A plugin is marked as removed only after its delete succeeds.